**Effort level and `speed` in refusal fallback retries**

The client-side refusal fallback middleware in the Claude SDKs (beta) does not adapt a request's effort level or `speed` to suit the fallback model. If the fallback model doesn't support the value that the original request carried, the retry returns that model's 400 error. Set supported values on the fallback entry instead. Streaming adds a limit in TypeScript, C#, Java and Ruby, where `model` and `speed` are the only entry fields that apply.